A platform engineer, Daniel, has been asked what it would take to run many AI coding workers in the cloud. The tutorials he has found stop at tiny demos and say little about the systems underneath.

Augment Code and Anthropic address this gap in their on-demand webinar "Scaling development with remote agents: Best practices and deep dive with Augment Code." Remote agents are AI agents running in the cloud, and two of the webinar's listed topics match Daniel's assignment. "Technical architecture insights" offers a behind-the-scenes look at the infrastructure and technical challenges of building remote agents at scale. "Practical implementation guidance" shows actual prompts, techniques and workflows that, according to the webinar's description, "work in production environments, not toy examples." The description also says the workshop goes beyond theory to show the implementation, prompts and infrastructure powering end-to-end task completion.